Managed Agents MCP integration divides its configuration among three objects. The agent declares the MCP server, giving its name and URL but no authentication. A vault stores the credentials. The session, when created, attaches one or more vaults that contain credentials for the MCP server URLs the agent declared. In the Claude PHP SDK, agents, vaults and sessions are all reached through the `$client->beta` namespace.